In a language-learning app, a settings menu lets teachers pick which Claude model turns a linked news article into a vocabulary quiz. The developer needs to know which models belong in that menu, since every option has to be able to read the link.

The relevant feature on Claude Platform is the web fetch tool, which retrieves webpages and PDFs. It supports these models:

- Fable: `claude-fable-5-2`, `claude-fable-5-1`, `claude-fable-5`
- Mythos: `claude-mythos-5-2`, `claude-mythos-5-1`, `claude-mythos-5`, `claude-mythos-preview`
- Opus: `claude-opus-5-6`, `claude-opus-5-5`, `claude-opus-5`, `claude-opus-4-8`, `claude-opus-4-7`, `claude-opus-4-6`, `claude-opus-4-5-20251101`
- Sonnet: `claude-sonnet-5-6`, `claude-sonnet-5-5`, `claude-sonnet-5`, `claude-sonnet-4-6`
- Haiku: `claude-haiku-5-5`, `claude-haiku-4-5-20251001`

Dynamic filtering, where Claude runs code to trim fetched content before it enters context, has a narrower condition: Claude 4.6 and later models and Claude Mythos Preview. For Claude Mythos Preview, web fetch is available on the Claude API and Microsoft Foundry.